**One code path, two payers**

A back end that picks the payer at run time can send `billing_policy` on every Claude API request and vary only `bill_to`: `"user_profile"` bills the linked customer and `"self"` bills you. Choosing `"self"` doesn't exempt the call from the Linked billing beta header, so Python code keeps `user-profiles-billing-2026-10-01` and uses `client.beta.messages.create`. If Anthropic limits your organization to billing customers, the `"self"` branch fails with `linked_billing_required`.

```python
import anthropic

client = anthropic.Anthropic()
payer = "self"  # or "user_profile"

message = client.beta.messages.create(
    model="claude-opus-5-6",
    max_tokens=1024,
    messages=[{"role": "user", "content": "Draft a welcome note."}],
    betas=["user-profiles-billing-2026-10-01"],
    user_profile_id="uprof_01HV9Z",
    billing_policy={"type": "billing_policy", "bill_to": payer},
)
```